**Q: My PreToolUse hook in Claude Code rewrites tool input and adds an extra key. After updating, the key disappears, and some calls get denied. Bug?**

No, this is an intended change in Claude Code 2.1.300, released October 14, 2026. The `updatedInput` that PreToolUse and PermissionRequest hooks return (the replacement input for a tool call) is now validated the same way as Claude's own input. That has two effects. Unknown keys are dropped, which explains your missing key. Input that the tool rejects denies the call, which explains the denials. Check that the `updatedInput` your hook produces uses only keys the tool knows and values the tool accepts. The same rule covers PermissionRequest hooks.